**Using a saved command-line login from a Rust program**

A developer can log in at the terminal and let a program built on the Anthropic Rust SDK pick up that login, with no key in the environment. This works because `build`, on the SDK's builder, ends its credential search at the active profile, which is where the login is stored by default. Earlier candidates win if present: `ANTHROPIC_API_KEY` or `ANTHROPIC_AUTH_TOKEN` prevent the search, and `ANTHROPIC_PROFILE` or a workload identity come first within it. The command that saves the login belongs to `ant`, Anthropic's command-line tool:

```sh
ant auth login
```